Running out of iterations on an outcome in Claude Managed Agents (beta) leads to a short, fixed ending. A single acknowledgment turn takes place, the session then moves to `idle`, and no additional evaluation against the rubric is performed. A client that waits for another grader verdict after that final turn will not receive one. This ending is announced by a `span.outcome_evaluation_end` event whose `result` is `max_iterations_reached`.